Session creation is the moment when a mismatch between an agent's MCP servers and its environment's network policy shows up in Claude Managed Agents. If the agent declares servers that a deny-by-default (`limited`) environment does not permit, the create call returns a 400 that identifies the blocked hosts. Putting every MCP server domain into `allowed_hosts` resolves it. So does permitting the agent's configured endpoints as a group with `allow_mcp_servers`:

```json
{
  "networking": {
    "type": "limited",
    "allow_mcp_servers": true
  }
}
```